# Planning Scenario: A Study Tool That Reuses One Long Reading on Claude

A tutor is building a Python tool around a single lengthy course reading. Students send requests about it during a class, each carrying the full text in the system prompt. Three planning questions decide whether prompt caching on the Claude API pays off.

**Is the context large and repeated?** Yes. A system prompt built around a big document and sent again and again is the case caching addresses, with savings of up to 90%.

**Will the start of the request stay the same?** The saving depends on it. Caching compares prefixes, the leading portion of the request, and a single differing byte invalidates whatever comes after that point. The tutor had planned to open the system prompt with each student's name. That small variation would precede the reading and void the cache for all of it, so the name is kept out of the system prompt, which stays frozen. Should the tool gain tool definitions later, their order must be deterministic for the same reason.

**How long should the entry last?** Requests may arrive more than 5 minutes apart, and 5 minutes is the default time-to-live (TTL). The tutor marks the system block by hand with a one-hour TTL:

```python
import anthropic

client = anthropic.Anthropic()

response = client.messages.create(
    model="claude-opus-5-6",
    max_tokens=16000,
    system=[{
        "type": "text",
        "text": "You are an expert on this large document...",
        "cache_control": {"type": "ephemeral", "ttl": "1h"}
    }],
    messages=[{"role": "user", "content": "Summarize the key points"}]
)
```

In the real tool, the reading goes in the block's `text`, and each student's request replaces the string in `messages`.